The beta header for server-side fallback comes in two accepted versions: `server-side-fallback-2026-07-01` and `server-side-fallback-2026-06-01`. One of them is required on each Claude Messages API request that uses the feature, which retries a refused request on another model. The Python SDK takes the value in the `betas` list of `client.beta.messages.create`:

```python
client = anthropic.Anthropic()

response = client.beta.messages.create(
    model="claude-opus-5-6",
    max_tokens=1024,
    fallbacks="default",
    messages=[
        {"role": "user", "content": "How do I prevent buffer overflows in C?"}
    ],
    betas=["server-side-fallback-2026-07-01"],
)
print(response.model)
```